A developer runs a language-tutoring chat app on Claude Fable 5.2. To keep long lessons affordable, her code summarizes everything older than the last few exchanges and sends those recent exchanges word for word. Test replays show that reasoning is being dropped from exactly the turns she kept.

This pattern is keep-tail compaction, and it conflicts with preserved thinking on the Claude API. Each `thinking` block carries a `signature` recording the system prompt, the tools and every earlier message, and the API requires a match when the block is sent back. The kept turns were produced with the full history in front of them. Once a summary replaces that history, their blocks fail the prefix check.

Without the `compact-2026-09-04` beta, keep-tail compaction has no append-only client-side form, meaning no version that leaves already-sent content unchanged. Keeping more or fewer recent turns doesn't help, because any kept turn fails.